A failed check on `transcripts_storage` makes the Admin API's External Storage attach request (customer-owned storage, Enterprise Frontier Safeguards beta) return a 400 and change nothing, so a `safeguards_storage` sent alongside isn't attached either. When `error.details.error_code` is `storage_verification_failed` and `failed_checks` holds one `transcripts_support` object, resending won't help on Amazon S3, and the `message` gives the reason; on Google Cloud Storage, follow the `message` and resend. For checks other than `transcripts_support` and `already_registered`, fix what the `message` describes, then send again.